While reviewing the agent definitions in a contract-analysis plugin, a developer notices two files with nearly the same name and asks whether one duplicates the other.

They fill one role over two transports. In Anthropic's experimental Claude for Healthcare plugin, `documents-reader-mcp.md` is the Contract Reasoning reader agent, which reads the contracts the direct sweep couldn't finish. `documents-reader-cli.md` is the same role for the CLI transport. It uses Bash instead of MCP tools and has no ToolSearch, so it cannot go find another server.

The CLI reader is knowingly the weaker path. Its shell is scoped to `Bash(node:*)`, so a `curl` or `rm` in a poisoned contract is refused, but `node -e` can run anything. The scope raises the cost of an injection without containing one, so the MCP path is preferred when available.